The new projects experience gained coverage in two APIs on November 30, 2026, in beta for Claude Enterprise organizations. The Claude Enterprise Analytics API started reporting its daily usage at this endpoint:

```
GET /v1/organizations/analytics/projects
```

The classic project usage endpoint reports classic projects only. In the Compliance API, the project endpoints began returning these projects with `is_coordinated` set to `true` and with IDs that start with `chan_`.